**Setup succeeded, so I figured I'd have the setup token killed right away. Any reason to wait?**

Wait a little longer. While replacing a setup-created CA on a Claude Enterprise MCP tunnel, keep the setup token until the tunnel passes its tool-call test. A check after setup, such as an unchanged CA fingerprint, can still send you back to run setup again. Once the test passes, have an Owner revoke each token you obtained for this replacement under **Setup tokens**, skipping any that are already revoked. Helm installs need one more cleanup, deleting any `tunnel-setup` Secret:

```bash
kubectl -n mcp-tunnel delete secret tunnel-setup --ignore-not-found
```